The Claude Cookbook notebook "Latency Optimization on the Claude API" starts by building an eval, before it tunes any lever. That eval does two jobs: it measures latency, and it establishes a quality bar to hillclimb against, meaning to improve step by step while checking each change. The reason for this order is that a fast agent is relatively easy to make, while a fast agent that maintains the desired behavior is harder.